**`data_refreshed_at` in the token usage response**

`data_refreshed_at` is a top-level field in the response of the Claude API's beta endpoint `GET /v1/organizations/analytics/usage`. It is the RFC 3339 timestamp of the export the response was served from, and it acts as a watermark: data beyond it is incomplete. For stable results, set the `ending_at` parameter to this value or earlier. When no export yet covers any part of the requested range, the field is null and `data` is empty. Organizations with HIPAA readiness enabled cannot use the endpoint.